# Why SEP-1319 Restructured the MCP Specification

SEP-1319, titled "Decouple Request Payload from RPC Methods Definition", is a Standards Track proposal for the Model Context Protocol (MCP). @kurtisvg created it on 2025-08-08 in PR #1319. It had no sponsor, and its status is Final.

The proposal is a structural refactoring of the specification. A request's payload, meaning the data that the request carries, becomes an independent definition, and the definition of the RPC method (the remote procedure that transports the data) refers to it. `CallToolRequest` is the proposal's example. The stated aim is a specification that is clearer, more modular and easier to maintain.

At the time of writing, MCP tied each payload tightly to its JSON-RPC method. SEP-1319 named three problems with that design.

**Reduced clarity.** A developer who wanted to know what data a request exchanged first had to parse the JSON-RPC transport structure mentally. The added cognitive load made the specification hard to read and hard to implement correctly.

**Hindered maintainability.** A structure written inline in one method could not be reused by another method. The result was redundancy, and future protocol updates became more complex and more prone to error.

**Tight coupling to JSON-RPC.** The proposal ranked this problem as the most critical. The coupling was the primary blocker to defining bindings for other transport protocols. gRPC, a popular request from the community, was the example given. Supporting such a transport calls for request and response messages defined in a transport-agnostic way, and the inline structure made that practically impossible.